A plant manager arrives at 6 a.m. and wants to know whether the numbers in front of her cover last night's shift or some earlier day. The daily-production-report skill in Anthropic's Claude for Manufacturing plugin, which builds the morning production report, settles this in step 1 of its workflow. It confirms freshness through the `data-consolidate` skill, which produces the plant's joined dataset, by reading that skill's data quality report and the `as_of` value on each row.

If last night's export did not land, the report says so at the top. The notice has a fixed position: directly under any safety block. Nothing about data age may appear above a safety-flagged record, not even a one-line note. When she opens the page, she reads any safety items first and the warning about a missing export immediately after them.